**Can Claude's vision feature retouch or create pictures?**

*Since the Claude API takes images as input, I assumed I could upload a product shot, ask it to remove the background, and get a new file back. Which option enables that?*

No option does, because Claude's vision capability covers image understanding only. You send a picture in an `image` content block, and Claude can interpret and analyze it, for example by describing the product or comparing it with a second photo in the same request. It cannot generate, produce, edit, manipulate, or create images. Background removal is an edit, so that step belongs to a different tool in your pipeline, while Claude handles questions about what the shot shows.